**Q: Zoom describes `webinar:write` as "View and manage", so I assume its API list includes the Get and List calls as well. Correct?**

A: It doesn't. The descriptions do begin that way: `webinar:write` is "View and manage your webinars", and `webinar:write:admin` is "View and manage all user Webinars". But in the classic OAuth scopes reference of the partner-built Zoom plugin, part of Anthropic's knowledge-work-plugins repository, both scopes list the same 30 associated APIs, and none of them is a Get or List API. The entries are operations such as Create a webinar, Update a webinar and Add panelists. Read calls such as Get a webinar and List webinars appear under `webinar:read` and `webinar:read:admin` instead.